A full timestamp such as "2024-01-15 14:30:25" and a short clock reading such as "14:30" can both come from the same Python tool function, a function that Claude calls in an application built with the Claude API. The long form appears when no argument is given, because the default is `"%Y-%m-%d %H:%M:%S"`. The short form appears with `"%H:%M"`. The function is `get_current_datetime`, and the parameter that selects the output is `date_format`.

```python
def get_current_datetime(date_format="%Y-%m-%d %H:%M:%S"):
    if not date_format:
        raise ValueError("date_format cannot be empty")
    return datetime.now().strftime(date_format)

get_current_datetime()         # "2024-01-15 14:30:25"
get_current_datetime("%H:%M")  # "14:30"
```